API keys with rotation policies are, according to Anthropic's guide "Zero Trust for AI agents", a known gap and not a legitimate posture for Foundation, the guide's minimum viable security tier. Its reasoning is that rotating a credential that can be grepped out of a lockfile does not meaningfully raise the cost to an AI-assisted attacker. Organizations running rotated keys today are advised to move to short-lived tokens first and to bind credentials to hardware wherever they can.